Files can be lost along with an idle Code session in Claude Desktop on third-party (3P) when the user never picked a working folder, because the app's automatic cleanup wipes the folder it created and all its contents. Two conditions prevent this: another session is still using the folder, or, from version 19.28495.1, some file there changed within the period, which preserves the session as well. The behavior applies to the private folder of a session started without choosing a folder, under `codeSessionRetentionDays`.